**Also include the organization’s marketplaces, when selected (Enterprise Admin Console)**

**Also include the organization’s marketplaces** is a checkbox under **Plugin marketplaces** in a Claude Desktop 3P permission policy. If it is selected in the user's highest-ranked policy that sets **Plugin marketplaces**, the user gets that policy's marketplaces, then those of each lower-ranked policy that also has the checkbox selected, and then the organization-wide ones. A marketplace that appears in several of these lists, even with a different **Ref**, takes its settings from the first of them.